Seconds instead of manual writing is the speed benefit claimed for having Claude generate an agent configuration, and three further benefits are listed beside it. The output is said to follow proven patterns (consistent), to supply the full system prompt structure (complete), and to include edge cases and quality checks (comprehensive). These are the claims, made about Claude with no model version specified, of the AI-Assisted Agent Generation Template, a file in the agent-development skill of the plugin-dev plugin in anthropics/claude-plugins-official.